Every evening, twelve car-wash locations each trigger a job that turns equipment logs into a shift report. The developer planning it wants to know which steps happen at installation and which happen every night.

Claude Managed Agents intends two phases. Setup happens once: `agents.create()` produces an agent, a persisted and versioned configuration of model, system prompt and tools, and the resulting `agent_id` is stored in config, an environment variable or a database. Runtime happens on every invocation: the job starts a session, a stateful interaction that references the existing agent by ID.

```
setup (once):           agents.create()  -> store agent_id in config/env/db
runtime (every call):   sessions.create(agent={type:..., id: ID})
```

All twelve nightly jobs read the same stored ID and run only the second line. Putting `agents.create()` in the nightly job would accumulate orphaned agents and add create latency to each report.